**Monitoring design: alerts for a Safety Cases API integration**

An alert on status code alone loses information, because Safety Cases API errors are diagnosed partly by how far they spread. Track all requests and message reads (requests to read a flagged message) as separate series, and attach these notes to the alerts.

1. **400 on all requests.** Verify that the Compliance API is turned on and that no request omits the `anthropic-version` header.
2. **400 on a message read.** Include `error.details.error_code` in the alert, since that value identifies the cause.
3. **429 or 503.** Retry later. On Claude Platform on AWS or Claude Models on Google Cloud (Anthropic managed), message reads have a rate limit, so compare your read volume with it.
4. **503 that keeps recurring for one message.** Check the workspace's customer-managed key, if it has one. On Claude Platform on AWS, a message sent before the workspace started using its safety data bucket can keep producing this error. If the message stays unreadable, move to its Transcript or your own logs.
5. **404 on a subset of message reads.** Compare the request with the limits on message reads, then try again later, as this error may clear. On any platform, a 404 that lasts can mean that the message expired, that it is no longer flagged, or that none of your Safety Cases lists it.
6. **404 on every message read.** Review the same limits and retry later. On Claude Platform, also confirm that you send an access token for flagged messages. If nothing changes, ask your Anthropic account team about two possible causes: message reads haven't been turned on for your organization, or its approval to turn off Anthropic Human Review is no longer in place.